To cut waiting time, Kourosh Sandhu, a product engineer at an insurance broker, wants the support agent's side to connect first and wait for the customer. His test joins keep failing.

The Zoom plugin's Cobrowse runbook (anthropics/knowledge-work-plugins) warns that starting the agent flow before the customer session is active often causes join failures in Zoom Cobrowse. Its recommended sequence begins with the customer:

1. The customer gets a customer JWT (a signed token) and starts the session.
2. The PIN is generated on the customer side and arrives through the `pincode_updated` event.
3. The agent gets an agent JWT and joins with that PIN.

Since the PIN comes from the customer side in step 2, Kourosh should hold the agent's join until the customer session is active and its PIN exists.